**Layout of a Claude Code `CLAUDE.md` that imports `AGENTS.md`**

A `CLAUDE.md` that imports `AGENTS.md` holds the import first and any Claude-specific instructions after it. `CLAUDE.md` is the markdown file of persistent instructions that Claude Code reads at session start, and `AGENTS.md` is the instruction file shared with other coding tools.

```markdown
@AGENTS.md

## Claude Code

Use plan mode for changes under `src/billing/`.
```

Here the opening line loads the shared instructions. The `## Claude Code` heading then introduces a rule meant for Claude: use plan mode when changing anything under `src/billing/`.